The setup file for customer-owned storage on Google Cloud Storage sets the bucket's default encryption key, and that key should not be changed afterward. In Enterprise Frontier Safeguards (beta), customer-owned storage is your own bucket attached to a workspace. Anthropic verifies the default key each time you attach the bucket to a workspace, confirming that it is still the key the bucket had when you activated it.